A URL source block lets a request to Claude's Messages API reference an image or a PDF directly through its URL. Anthropic added these blocks on February 27, 2025. Their arrival meant that developers no longer had to base64-encode images and PDFs in order to include them in a Messages API request.